**Briefing: the Squarespace plugin for Claude**

The Squarespace plugin appears in the Claude marketplace at claude.com/marketplace/plugins/squarespace, where it carries an "Add to Claude" button. Its listing describes it in one line: "Find a domain name for your next idea, and run your Squarespace store's orders, products and customers, all from Claude."

That description addresses two audiences. The first is someone with a new idea who needs a name and a domain. This person can ask Claude whether a particular domain is available and what it costs, or ask for name ideas that fit the business. Two of the plugin's tools carry domains in their names: `squarespace_search_domains` and `squarespace_generate_domain_names`.

The second audience is people already selling on Squarespace. According to the listing, they can see their latest orders, add and update products, and keep their customer contacts up to date, all in the same conversation with Claude.

The listing names 16 tools, which group as follows:

- Domains account for two tools.
- Products account for six tools, three that create and three that work with existing products.
- Customer contacts account for four tools.
- Orders account for two tools.
- The remaining two are `account_websites_list` and `squarespace_list_store_pages`.

Fifteen of the 16 names begin with the prefix `squarespace_`. The exception is `account_websites_list`.